Claude Tag works for Carvana's retail science team from a standing prompt and a fixed format for root-cause write-ups. Anthropic's case study says it picked up that format once, from a single prompt, and has kept to it since. For each alert, Claude Tag works out who owns the broken code, tags them, and lays out its analysis in the shape the team asked for. Engineers then ask it to open the pull request straight from the analysis, in the same Slack thread.